Each plugin directory in Anthropic's Claude for Legal repository follows one shape:

```
<plugin>/
  .claude-plugin/plugin.json
  CLAUDE.md
  README.md
  skills/
  agents/
  hooks/
```

`CLAUDE.md` is a template practice profile, filled in by `/<plugin>:cold-start-interview`. Every skill in `skills/` is a `/<plugin>:<skill>` slash command. `agents/` holds scheduled agents and `hooks/` holds pre- and post-tool hooks, in both cases only if the plugin has any.